**Decision guide: choosing `max_jwt_lifetime_seconds` for a Microsoft Entra issuer**

In Workload Identity Federation for the Claude API, an Azure workload presents a Microsoft Entra token and receives an Anthropic access token. The federation issuer is the record that registers an Entra tenant with Anthropic, and every federated tenant needs its own. Its `max_jwt_lifetime_seconds` field caps the accepted gap between a token's `iat` and `exp` claims. The right value depends on what the tenant runs.

| Situation in the tenant | Value |
|---|---|
| Only Azure Kubernetes Service (AKS) pods on Entra Workload Identity, with default `client_credentials` lifetimes | `7500` |
| AKS pods whose tokens exceed 7,500 seconds because of a tenant token-lifetime policy or Continuous Access Evaluation (CAE) | Raised to match the decoded `exp` minus `iat` |
| AKS pods plus managed identity workloads | `86400`, which serves both paths |

A limit that is too low breaks authentication. Tokens that outlive it are refused with an opaque `401` `authentication_error` whose message is `Authentication failed`, until you raise the value on the **Issuers** tab of the Claude Console's Workload identity page.

A higher limit has a cost too: the longer the accepted lifetime, the longer a leaked Entra token can still be exchanged. Two controls address this. Matching the federation rule tightly on `oid`, the claim holding the managed identity's object ID, restricts which identities are able to exchange a token. If a token does leak, disable the federation rule.

The rest of the issuer does not change with this choice. For v2.0 tokens, `issuer_url` is `https://login.microsoftonline.com/<TENANT_ID>/v2.0`, and `jwks` is `{ "type": "discovery" }` because Entra serves an OIDC discovery document at that tenant-specific URL.